Moving an auto-parts lookup assistant from Python to PHP, a developer has notes full of names like `max_tokens` and `max_iterations` and is unsure how PHP spells them. The PHP SDK's tool runner for the Claude API, a beta helper that runs tools and manages the conversation, takes camelCase named parameters:

```php
$runner = $client->beta->messages->toolRunner(
    maxTokens: 1024,
    messages: [
        ['role' => 'user', 'content' => 'Which brake pads fit a 2019 hatchback?'],
    ],
    model: Model::CLAUDE_OPUS_5_6,
    tools: [$findPart],
    maxIterations: 10,
);
```

Here `$findPart` is the shop's own tool, and `maxIterations` bounds the loop. The same spelling applies after creation. You read the limit with `$runner->getParams()['maxTokens']` and write it with `$runner->setMessagesParams(['maxTokens' => 2048])`. That setter does more than change a number: used inside the loop, it also makes the runner skip its automatic append of the current turn.